**Letter to a new teammate: how we write tool schemas for Claude Opus 5.6**

Welcome, Priya. You'll maintain the tools for our museum-catalog assistant. They use strict tool use, which means that each tool sets `strict: true` and Claude's input is expected to match its `input_schema`. These rules also apply to structured outputs.

Start by asking which values a donor's description might leave out. Many never give a year. If the schema demands a value that the text lacks, Claude Opus 5.6 can invent one or fail to match the schema, and retrying might not fix it. Make such fields optional or let them be `null`. Our prompt says to return `null` for unknown years, so the schema has to permit that:

```json
{"anyOf": [{"type": "integer"}, {"type": "null"}]}
```

You'll find older schemas that use `nullable` for this. Replace it with the `anyOf` form above, which lists the original schema and the null type. Strip any other keyword that isn't part of JSON Schema too, since Claude Opus 5.6 answers most of them with a 400 error. Timing matters here: a changed tool schema counts as an edit to earlier turns, and Claude Opus 5.6 conversations need to be append-only. Roll the cleanup out in new conversations when you can.

Don't ration optional fields or tools out of habit. Claude 5.5 and earlier models allowed 20 strict tools per request, while Claude Opus 5.6 allows 256 and doesn't apply the limits on optional and union-type parameters. The remaining JSON Schema limitations hold, such as `additionalProperties: false` on every object.

In your handlers, look values up by key. Claude Opus 5.6 can emit optional fields, and all fields of a strict tool's input, in any order.